**Q: Since programmatic tool calling keeps large tool outputs out of Claude's context window, does it count as zero data retention?**

No. Programmatic tool calling is not eligible for zero data retention (ZDR). Keeping data out of the context window is a different matter from not storing it. The feature has Claude write code that calls your tools, and that code runs in code execution containers, the same sandbox containers that the code execution tool uses. Container data, including execution artifacts and outputs, is retained for up to 30 days. The ineligibility applies to Messages API requests sent to `/v1/messages` that use the `code_execution` tool.